**Q: My understanding is that every breaking-change finding on anthropics/terraform-provider-anthropic has to come with a reproduction config. Is that right?**

Not every one. REVIEW.md in that repository tells reviewers to add a configuration when the break is not obvious, so a finding whose break is already obvious can go without one. When a configuration is included, it has two properties. It is the smallest one that shows the break, and it is written against the base branch. The base matters because the review instructions treat the base branch as released: a breaking change is one that makes something work worse with a provider built from the head than with one built from the base.